Every MCP server that an independent bookstore network exposes to Claude sits on a `10.x` address. Its developer would like the connection software to reach that part of the network and nothing else.

In the Claude Enterprise MCP tunnel stack, the `upstream.allowed_ips` field of `mcp-proxy` holds the IPv4 addresses or ranges that the proxy can connect to. Left unset, it allows `10.0.0.0/8`, `172.16.0.0/12` and `192.168.0.0/16`. A list that the developer writes takes the place of all three, so one entry does the job once the change is applied:

```yaml
upstream:
  allowed_ips:
    - 10.0.0.0/8
```

The same behavior can surprise the team later. A server added at a `172.16.x` or `192.168.x` address is no longer covered, because the defaults aren't merged in, and its range has to be listed.